"Best Practices for Government: Cyber Defense and Incident Response with Claude" is a webinar that Anthropic scheduled for January 27, 2027. Its announced time slot runs from 9:00 to 9:45 AM PT, a 45-minute session. The featured speakers, all from Anthropic, are Michael Caracciolo (Marketing, Public Sector), Omkhar Arasaratnam (Member of Technical Staff, Product Engineering) and Lizzie Alvarado Ford (Technical Staff, Public Sector).